**Q: Can someone show a full JSON example of restricting web search and web fetch by domain in Claude Managed Agents?**

This toolset entry goes in the agent's `tools` array:

```json
{
  "type": "agent_toolset_20260401",
  "default_config": { "permission_policy": { "type": "auto" } },
  "configs": [
    {
      "type": "web_search",
      "name": "web_search",
      "enabled": true,
      "allowed_domains": ["docs.example.com", "arxiv.org"],
      "user_location": { "type": "approximate", "country": "US", "timezone": "America/Los_Angeles" }
    },
    {
      "type": "web_fetch",
      "name": "web_fetch",
      "enabled": true,
      "blocked_domains": ["ads.example.com"],
      "max_content_tokens": 50000
    }
  ]
}
```

`default_config` sets `auto` as the toolset's permission policy. The `web_search` entry can reach only the two hosts in `allowed_domains` and supplies an approximate US location with a Los Angeles timezone. The `web_fetch` entry cannot reach `ads.example.com`, and `max_content_tokens` caps the fetched text entering context at 50000. Each entry uses just one kind of domain list, because `allowed_domains` and `blocked_domains` can't share an entry.